# Timeline of an Electron App Session with the Zoom Meeting SDK

The Zoom plugin for Claude describes the recommended run of an Electron Meeting SDK app as a sequence diagram with eight entries. They are given here in order, grouped by phase.

**Startup.** The app begins with `initSDK`. This corresponds to initializing the SDK wrapper, which the plugin calls the `zoom_sdk` level init. Next is `authWithJwt`, where the app authenticates through the auth service using an SDK JWT as its token.

**Entry.** With authentication done, the app creates or gets the meeting service. That service is the route into the meeting, and the entry that follows is `joinMeeting`/`startMeeting`, covering both joining a meeting and starting one.

**In the meeting.** The app subscribes callbacks and then applies controller actions. In the plugin's recommended lifecycle, meeting controllers and events are bound only after the app has joined or started the meeting, and five areas are named: audio, video, participants, chat and share. Raw data and advanced modules come after that binding and are optional.

**Exit.** The last two entries are `leaveMeeting` and cleanup. Leaving is therefore not the end of the sequence, since cleanup is listed as a separate entry after it. According to the plugin, cleanup prevents stale state and callback leaks when the app is relaunched.

In full, the diagram's order is `initSDK`, `authWithJwt`, create/get meeting service, `joinMeeting`/`startMeeting`, subscribe callbacks, apply controller actions, `leaveMeeting`, cleanup.